**`Vertex auth cannot be probed from the main process.`**

`Vertex auth cannot be probed from the main process.` is the result that the **Test connection** button shows in earlier releases of Claude Desktop on 3P when the **Vertex AI** provider (Google Cloud's Agent Platform) is selected. In those releases, the button sends no test request, whichever **Credential kind** is chosen. To check the connection, apply and save the configuration, relaunch the app, complete any Google Cloud sign-in, and send Claude a message.